**Questions developers ask about keys and tokens in the Anthropic Rust SDK**

*Can I set the API key in code?*
Yes. Swap `Client::from_env()` for the builder, chain what you want to set, and call `.build()?` last:

```rust
let client = ClientBuilder::from_env()
    .api_key("my-anthropic-api-key")
    .build()?;
```

The same chain accepts `.base_url("https://gateway.example.com")` when requests should go to another address.

*My key is a personal or service account key scoped to the organization. Is anything else needed?*
The Claude API request should carry the workspace ID in the `anthropic-workspace-id` header. The Rust SDK offers a per-request option for selecting the workspace.

*What if I have to send my own access tokens?*
That comes up when, for instance, a gateway sits behind your company's sign-in. Give the builder's `credentials()` method an async function whose job is to fetch a token.

*Will that function run on every request?*
The client keeps the fetched token in a cache. It gets a fresh one ahead of expiry, and also after a response with status 401.

*What does the function return?*
An `AccessToken`, found in `anthropic::credentials`. `AccessToken::new(secret)` wraps the token string. If you know how long the token lasts, add `.expires_in(lifetime)`. That step is optional, so a token with no known lifetime can be returned as is.

*Are these method names stable?*
The Rust SDK is still in beta, and breaking changes can arrive in minor releases before 1.0. Check your client setup whenever you move to a new minor version.